Dario, a backend engineer at a freight broker, copied the event names from the code that follows his agent's live output into a new notification handler. Some notifications now arrive under names his handler doesn't recognize.

The mismatch is expected in Claude Managed Agents. A session's events can be followed on a stream, and lifecycle events can also be delivered as webhooks, but some webhook event names differ from the stream's names. One example of a differing webhook name is `session.status_idled`. Dario should therefore take his names from the webhook documentation at `/managed-agents/webhooks` instead of reusing his stream list.

He can also handle `session.budget_reached`, a webhook event that relates to a session's `budget`, the hard cap on one session's list cost. The two names to match exactly are:

```
session.status_idled
session.budget_reached
```